"Can the answers we file be overwritten from Anthropic's side?" wonders a developer at a crossword-building app, who is about to keep a nightly backup copy just in case. With an Amazon S3 bucket set up for Enterprise Frontier Safeguards (EFS) on Claude Platform, Anthropic handles review files through the review IAM role, and that role cannot write, change or delete your responses. It can only read and list them. It cannot read a transcript either.

Through the role, Anthropic also writes, reads and lists review cases and writes summaries and notices. Deletion is confined to sessions whose source identity, the label naming a session's job, is `anthropic-efs-review-removal`. Such a session can do two things in S3: list versions of review cases, summaries and notices, and permanently delete them.